`transcripts/` is the prefix where Transcripts are written in an Amazon S3 bucket set up as customer-owned storage for Enterprise Frontier Safeguards (beta). The IAM role ending in `transcripts` does the writing, and it can also list and permanently delete Transcript versions. That role has `kms:GenerateDataKey` and `kms:Decrypt` on the bucket's KMS key, yet it can't read a Transcript. The `review` role has no ability to read one either.